**`--push-outcome-on-release` on a Claude Code self-hosted runner**

`--push-outcome-on-release` drew two warnings in the Claude Code 2.1.345 notes (December 10, 2026) for self-hosted runners. With this flag, a session resumed on a kept disk could hold old copies of files, and committing them could undo a teammate's work; the advice was a new disk for each session. Also, a slow push could hold its session for up to 15 minutes, and a runner should be given at least 110 seconds to stop.